**Batch effects in single-cell RNA-seq, and how scVI and scANVI address them**

Single-cell RNA sequencing (scRNA-seq) datasets often carry batch effects, meaning differences tied to how and where the data was produced. Anthropic's GitHub repository anthropics/knowledge-work-plugins contains a bio-research plugin whose scvi-tools skill includes a reference file on this problem, `scrna_integration.md`. The file covers batch correction and dataset integration with two models: scVI, which is unsupervised, and scANVI, which is semi-supervised and makes use of cell type labels.

The reference names four origins of batch effects:

- different donors or patients
- different experimental batches
- different technologies, such as 10x v2 versus v3
- different studies

Both models respond in the same basic way. They learn a shared latent space, a common representation of all the cells, in which batch effects are removed while biological variation is preserved.

The two differ in what they require. scVI needs no labels, so the reference assigns it to exploratory analysis and to data for which labels are unavailable. scANVI is an extension of scVI that adds cell type labels for better biological preservation. It does need labels, but a partial set is acceptable.

Integration quality can then be judged by eye. The reference draws three panels side by side and colors each one by batch. The first is a PCA plot of the data before integration, titled "Before (PCA)". The second, "After scVI", is a UMAP built from neighbors computed on `X_scVI`, the latent representation from scVI. The third, "After scANVI", is a UMAP built from neighbors computed on `X_scANVI`, the corresponding representation from scANVI.